Priya runs platform engineering at a logistics company. Every morning she runs a hand-written check to see whether anything has changed at the organization level of her company's Claude API account, and she would rather be told when something happens.

The Claude API lets her register an organization webhook endpoint, an HTTPS URL that Anthropic sends event deliveries to. She creates one with `POST /v1/organizations/webhooks`, whose full URL is `https://api.anthropic.com/v1/organizations/webhooks`. The operation is in beta, so every request must carry this header:

```
anthropic-beta: webhooks-2026-10-07
```

Without that header the call returns `404`. It also returns `404` until Anthropic has turned organization webhook endpoints on for her organization. The feature is not available to organizations with HIPAA readiness enabled.